Allowing a plugin marketplace and registering it are separate jobs in Claude Code. An administrator who allowlists a source in managed settings has only permitted users to add it, and no registration follows from that. Pre-registration is done with `extraKnownMarketplaces`. The permission side is `strictKnownMarketplaces`, which may also appear under the alias `allowedMarketplaces`. Using both the allowlist and `extraKnownMarketplaces` in one file restricts what users may add and registers marketplaces ahead of time.